# Two `view` settings compared in `anthropic_beta_memory`

The `anthropic_beta_memory` data source of the Anthropic Terraform provider reads a memory, meaning a text document stored at a path in a memory store. Its schema has a setting named `view` in two places: as a top-level argument and as a field of the nested `find_one_by` attribute, where it sits beside the two other optional fields, `depth` and `path_prefix`. The allowed values match, but the defaults are described differently.

| | Top-level `view` | `find_one_by` field `view` |
|---|---|---|
| Values | "basic", "full" | "basic", "full" |
| Controls | Whether a `memory` or `memory_version` in the response includes its `content` | Whether each memory in the response includes `content` |
| Default | `full` on retrieve operations; `basic` on list, create and update operations | `basic` |
| Limit with `full` | List operations return at most 20 items per page | A page holds at most 20 items |

Both settings govern `content`. That read-only attribute carries the memory's text in UTF-8, has a maximum size of 100 kB (102,400 bytes), and is `null` whenever the response uses `view=basic`.

The practical difference lies in what happens when nothing is specified. A retrieve operation returns the text by default. Inside `find_one_by`, the default of `basic` sets `content` to `null`, so the text has to be requested:

```hcl
data "anthropic_beta_memory" "todo" {
  memory_store_id = "memstore_..."
  find_one_by = {
    path_prefix = "/notes/"
    view        = "full"
  }
}
```

With `full` chosen here, each page of results is capped at 20 items.